### The batch that never finishes

**Asker:** Our overnight Claude API eval sat at 199 of 200 cases all morning. The last connection was still open and receiving bytes, so our watchdog never tripped. How is that possible?

**Answer:** A hung streaming connection can emit keepalives indefinitely. A watchdog that resets on activity (an inactivity timer) sees that traffic, treats the stream as alive and never fires, so the worker slot stays occupied. Give every case a hard wall-clock ceiling on its total time, independent of whether the stream looks alive. Only that kind of ceiling reclaims the slot. When it fires, record the attempt in the `errors.jsonl` sidecar as a timeout, never as a score of zero.